**Q: After moving to Anthropic Terraform provider 0.2.0, `validate` and `plan` give no errors. That means I caught every old string comparison, right?**

A: It doesn't. Version 0.2.0 changed settings such as `model.effort` from strings to objects, and a string comparison that you haven't edited gives no error from `validate` or `plan`. Its result changes instead: `model.effort == "high"` is always `false`, and `model.effort != "low"` is always `true`. This line therefore plans to destroy the resource it is on:

```hcl
count = model.effort == "high" ? 1 : 0
```

Read the first plan before you apply it. The edited form of the first comparison is `model.effort.high != null`.